**Q: Our computer use agent fails on Claude Opus 5.6 with `does not support tool types: computer_20251124`. Did we forget a beta header?**

No, the tool type is the issue. `computer_20251124` draws that 400 on Claude Opus 5.6 and Claude Sonnet 5.6, on Claude Opus 5.5 when called on the Claude API, and on Claude Fable 5.2 and Claude Mythos 5.2 everywhere other than Amazon Bedrock. The replacement tool definition is:

```json
{ "type": "computer_toolset_20260801" }
```

It needs no beta header, and you leave out both `name` and the display size. Swapping the definition is only part of the job: your agent loop must also be updated to handle calls to the toolset's member tools.